A developer who finds a wordless reasoning entry in a Claude API response can tell its cause from the block type. If the request set the thinking `display` value to `"omitted"` and the text is simply `""`, the entry is a `thinking` block; inserting a note or placeholder there has no effect, as the API disregards added text when the block is sent back. If the entry exists because reasoning was redacted for safety, it is a different kind of block, `redacted_thinking`.